Jonah is sure the directory misread his transit-schedule plugin when it turned down his version. He has drafted a long explanation and is hunting for somewhere to send it.

Anthropic's directory takes appeals inside the developer portal, for both a refusal (which stops one version) and a rejection (which stops the submission until it is resubmitted). Jonah's steps:

1. Open the plugin from **Submissions** at claude.ai/directory/manage.
2. Select **Appeal this decision**.
3. Say why the decision should change, and write the statement.
4. Select **Send appeal**.

Replies show on the appeal's case page, so that is where he should look for an answer. A member who can edit the plugin can appeal each decision once, so his statement should be complete before he sends it. If the plugin's page offers no appeal, he contacts Anthropic.